A surf-forecast site publishes a written outlook each dawn. Today a small server exists only to wake up, start the agent and go back to sleep, and in the off-season someone has to remember to comment out the job.

Scheduled deployments in Claude Managed Agents (beta) cover this need: they run an agent on a recurring cron schedule. The feature is made of two kinds of object, deployments and deployment runs, which the SDK exposes under `client.beta.deployments` and `client.beta.deployment_runs`, setting the `managed-agents-2026-04-01` beta header automatically. A deployment can be paused, which handles the off-season, and auto-pause exists as well.

Nobody is watching at dawn, so a spending limit is useful. Deployment budgets provide spend caps for scheduled deployments. Managed Agents budget amounts are in cents, so "500" is $5.